**When should a Claude coding agent tick a feature off in its memory files? Once the code is written, surely?**

Not yet. In the memory tool's multisession software development pattern, where each session resumes from files that earlier sessions left under `/memories`, a feature counts as complete only after end-to-end verification confirms that it works. Having written the code doesn't qualify.

The pattern's key principle has a second part: work on one feature at a time.

Following the principle keeps the progress log accurate from session to session. The progress log is the memory file that tracks what has been done and what comes next. Later sessions restore the project's state by reading it, so a feature marked done too early would hand them a wrong starting point.